**The `clear_thinking_20251015` context edit**

`clear_thinking_20251015` is a Claude API context edit that clears extended-thinking blocks. It uses the same config shape as `clear_tool_uses_20250919`, the edit that clears old tool results, with a different `type`. When both are used, `clear_thinking_20251015` must be the first entry in the `edits` array. In Python, the order looks like this:

```python
context_management={
    "edits": [
        {"type": "clear_thinking_20251015"},
        {
            "type": "clear_tool_uses_20250919",
            "trigger": {"type": "input_tokens", "value": 30_000},
            "keep": {"type": "tool_uses", "value": 4},
        },
    ]
}
```